Recording what an aborted dream consumed calls for a short wait. Dreams in Claude Managed Agents (research preview) are memory curation jobs billed at standard API token rates for the selected model. Cancellation changes the status at once, but work that was already in flight winds down afterward, and the reported token totals might move for a few more seconds. An application that logs the final figure should therefore poll the dream after canceling it and take the value once the `usage` fields have stabilized.